**Code review: a Python helper that reprices Claude Sonnet token counts**

The pull request adds a function meant to reproduce the dollar figures in Anthropic's "Optimizing for cost and intelligence" guide from recorded token counts. Rates are USD per million tokens.

```python
RATES = {
    "Claude Sonnet 5":   {"input": 2.00, "output": 10.00},
    "Claude Sonnet 5.5": {"input": 2.00, "output": 10.00, "cache_read": 0.20},
}

def invoice_total(model, tokens):
    return sum(tokens[k] * RATES[model][k] / 1_000_000 for k in tokens)
```

**Comment 1: the cache-read rate is wrong for this purpose.** A cache read is prompt content served from the prompt cache. The value 0.20 is Claude Sonnet 5.5's launch price. Anthropic's figures from the September 24, 2026, runs apply the current price, $0.10 USD per million tokens, to each run's recorded token counts. Change it to 0.10. Don't copy that value to other rows, because the price of a cache read differs by model.

**Comment 2: input and output rates are correct.** The guide prices Claude Sonnet 5 at $2 USD per million input tokens and $10 USD per million output tokens, and the September 24 Claude Sonnet 5.5 figures use the same pair.

**Comment 3: rename the function.** Multiplying token counts by rates yields what the guide's charts label "notional USD": each request's tokens priced at the stated rates, with no invoice involved. `notional_usd` describes the result accurately.

**Comment 4: document when the rates apply.** Unless noted, the guide's costs are USD at the list prices in effect when each benchmark ran, so one fixed table can't be assumed to fit every chart. Add a docstring saying so, and mention that the measurements are Anthropic-internal runs except where a reference says otherwise.